Disabling the WebFetch tool in Claude Code leaves mods free to fetch from the network. Neither the `CLAUDE_CODE_DISABLE_WEB_FETCH` variable nor a deny rule on `WebFetch` blocks them, and putting either one in managed settings makes no difference. Mods, which are plugins that execute code within Claude Code, do lose this ability when WebFetch is disallowed by the organization's policy: in that case Claude Code rejects each `$.http.fetch` request from every mod.